**The wait tool entry across a conversation**

The wait tool entry for Claude API async tools belongs in `tools` from the conversation's first request and stays on every later request that sends `tools`:

```json
{ "type": "wait_20261101", "name": "wait", "max_wait_seconds": 600 }
```

Introducing it partway through changes `tools`, and that affects prompt caching and preserved thinking. The entry is mandatory for any request whose `messages` contain a running result (one with `"status": "running"`) or a late result (one sent afterward for an earlier call). That requirement continues after every call has ended. Async tools need a model that supports them.